# Questions and answers: how the mcp-builder example guides the model that calls it

The MCP TypeScript SDK v2 example server in the mcp-builder skill, from Anthropic's anthropics/skills repository, puts guidance in tool descriptions, results and errors.

**How is the choice between the two tools explained?**
The description of `example_search_users` says to use `example_get_user` when a user ID is already known, and the description of `example_get_user` sends the caller to the search tool to find IDs. The search description also pairs everyday requests with arguments, for instance `"Look up john@acme.com" -> query="john@acme.com"`.

**Where is pagination explained?**
In the search description: when more matches exist, the result gives `next_offset`, and calling again with that offset returns the following page.

**What happens when a page is too long?**
The tool returns fewer users. While the text exceeds `CHARACTER_LIMIT` (`25_000`) and more than one user is left, it applies `users.slice(0, Math.ceil(users.length / 2))` and renders again. The `next_offset` value then marks the first omitted user.

**What does a search return?**
JSON mode yields the page as `structuredContent` together with the same page as JSON text. Markdown mode yields only text, and an empty Markdown result ends with "Try a shorter or different query."

**Why are HTTP errors rewritten?**
An error thrown inside a tool handler reaches the model as the result's text, so each message should say how to recover. A 401 prompts a check of the API key, and a 403 reports that permission to the resource is denied. A 404 advises checking the ID and names `example_search_users` as the place to get valid ones. A 429 says to wait a minute, and any other status is reported by its HTTP code.